**Can a role in Claude let someone create skills when the org-level setting has that turned off?**

Roles work within the org-level settings, not above them. In a Claude organization, role-based access control (RBAC) governs access to capabilities such as Cowork and Code, and that includes who can create and share skills. It does so inside the limits of the org-level skill and plugin policy settings in Organization settings > Plugins & skills (Policy tab): User-created skills, Skill sharing and Publishing. Think of it as two layers. The org-level policy determines which paths are open, and RBAC determines who gets those capabilities within that policy.